Yoodli, an AI roleplay platform built on Claude, has found users outside enterprise sales among individuals practicing everyday communication. CTO Derek Sessions said that users recovering from strokes, users with workplace anxiety and users who struggle with stammers have reached out to share how Yoodli helped them achieve their goals. He said the key for them was a private, safe space with endless practice. Professionals in healthcare and education also use the roleplays to prepare for emotionally complex conversations where clarity and empathy are critical.